Ahead of the holiday rush, the sole backend developer of an online toy store wants to know whether any Claude credential will run out in the middle of peak sales. Calendar reminders have been the only safeguard so far.

Anthropic's Admin API reports this directly. Every API key it returns includes an `expires_at` field that says when the key expires. For a key without an expiration the field is `null`, so a script has to handle that case before it compares dates. In the Python SDK:

```python
client = anthropic.Anthropic()

for api_key in client.organization.api_keys.list(limit=10, status="active"):
    if api_key.expires_at is None:
        print(f"{api_key.name}: no expiration")
    else:
        print(f"{api_key.name}: expires {api_key.expires_at}")
```

Because `workspace_id` is left out, the list covers every Developer API key that the credential can list. The loop keeps fetching pages, so `limit=10` only sets the page size.